**I thought fork subagents were a terminal-only thing. Why are they showing up in my Agent SDK runs, and can I disable them?**

The default changed in Claude Code 2.1.302 (October 16, 2026). Fork subagents, the ones with `subagent_type: "fork"`, were already on by default in the terminal, and that release turned them on by default in `claude -p`, the Agent SDK, the desktop app and VS Code too.

To turn them off, set this environment variable:

```
CLAUDE_CODE_FORK_SUBAGENT=0
```

One exception needs no setting at all: `claude mcp serve` never offers fork subagents.